Claude Haiku 4.5 is a legacy model on Claude Platform. Anthropic released it on October 15, 2025, and its lifecycle status reads "Active (legacy)", so requests to it still work. Its retirement will come no sooner than October 15, 2026. Claude Haiku 5.5 is now the current Haiku model, and developers who run Haiku 4.5 should consider migrating to it.